**Claude Code terminal data and the Claude Desktop on 3P export**

A Claude Desktop on third-party (3P) export, the zip file that a user creates on an old device and imports on a new one, doesn't move Claude Code sessions that were started in a terminal. It also leaves out Claude Code's own settings and plugins. Code sessions in Claude Desktop are treated differently: they move, with some exceptions, if the user copies and trusts their folders before importing.